# Configuration review: tool approvals in a third-party Claude Desktop deployment

An administrator proposed three changes to a third-party (3P) Claude Desktop configuration after v2.110.0 (2026-09-15). The reviewer's comments follow each one.

**Change 1: add an entry to `builtinToolPolicy`.**

```
"Bash": "ask"
```

*Approved.* Version 2.110.0 changed Chat to stop asking for approval when Claude hands back a file it produced. With advanced file analysis on (`chatAdvancedFileAnalysisEnabled`), Chat also stopped asking at each step of analyzing an attached file, which matched Cowork. This entry keeps the per-step prompt in both Chat and Cowork. Connector actions still ask without it.

**Change 2: in `managedMcpServers`, use this transport for a server that a plugin provides.**

```
transport: "policy-only"
```

*Approved.* The release allowed this value so that an entry can set tool permissions for a plugin's MCP server without declaring how to launch it. Please also reread the existing entries in `managedMcpServers` and `orgPluginSettings`. Version 2.110.0 made them apply to MCP servers from any installed plugin, including servers that run locally. It also made permission rules apply to tools whose names contain characters such as dots or spaces.

**Change 3: tidy the interface by hiding the Scheduled page.**

```
scheduledTasksEnabled: false
```

*Changes requested.* The description says that this only hides a page, but the key does more. Added in v2.110.0, `scheduledTasksEnabled` set to `false` turns off scheduled tasks in Cowork and Code. The Scheduled page is hidden, existing tasks stop running, and Claude can no longer schedule new work. Confirm that stopping existing tasks is intended before merging.